**`actor.groups` as the basis for group-based verdicts**

`actor.groups` is the list an Inference hooks server reads to apply policy by group, in Claude Enterprise organizations only. It has one object per group, each giving a `name`:

```json
"groups": [{ "name": "Finance" }]
```

Groups created in claude.ai appear alongside those provisioned by the identity provider, and an empty list means the user is in none. Names are imperfect keys: a rule on `Finance` covers every group with that name, and it no longer covers a group that gets renamed.